The maker of an inventory assistant for warehouses has one shared HTTP helper for all calls to the company's agent server. After seeing a new beta name in a credential example, he is about to add it to every request the helper sends.

That is more than workload authorization grants require. Grants are the beta feature of self-hosted Claude Managed Agents that lets the server get an OAuth access token for each agent. Among the steps that give an agent access, only the request creating the `wag` credential in a vault needs the `self-hosted-2026-12-01` beta. On that call, the header names two betas:

```bash
-H "anthropic-beta: managed-agents-2026-04-01,self-hosted-2026-12-01"
```

He can set this header in the one function that posts to `/v1/vaults/{vault_id}/credentials` and leave the shared helper unchanged.